`human_review_on_with_external_storage` is an HTTP 400 code returned by the Claude API's beta Create Workspace endpoint. It appears when the Workspace would have `inference_data_privacy.safeguards_storage`, the destination for data that Anthropic's safeguards systems retain, set to External Storage while `inference_data_privacy.human_review` is enabled. Anthropic doesn't offer human review of data in a customer's own storage. Two fixes exist: set `human_review` to `disabled`, which needs Anthropic's approval for the organization, or set `safeguards_storage` to `internal`. Sending `inference_data_privacy` requires `efs-2026-10-01` in `anthropic-beta`.